At a meeting-notes startup that offers Enterprise Frontier Safeguards (EFS) to business clients, the only alarm for a broken encryption key or storage bucket is a shared inbox that receives Anthropic's emails. A developer wants something sturdier than one mailbox.

A platform shouldn't count on the email alone. One added check sits with the clients: the startup asks those who hold their own bucket to confirm that new objects keep arriving in it. On Claude Platform, the startup can also subscribe to encryption key events and customer-owned storage events.

Once a failure is known, the startup tells the client who holds the key or bucket, who can fix it in their cloud account. Recovery works as it does for any failed key or failed bucket.